Enterprise Frontier Safeguards (EFS, in beta) setup in Anthropic's Verification Portal includes some choices that a company can't undo itself. Examples are linking another of the company's organizations, selecting **Customer use** when answering how an organization is used, and accepting the terms. A company that was approved through a software vendor's link should check each of these before confirming it while turning on EFS.